**Q: I've built a Claude Cowork workflow that I'm pretty happy with, but I'm worried my colleagues won't pick it up. How did people at Miro bring their teams along?**

Nicole Judson, Influencer Marketing Manager at Miro, recommended involving the people who will actually use the workflow in its setup. In Anthropic's Q&A on Claude Cowork she described two steps she took before going live: she recorded a Miro talktrack walking her team through the project, and she had them test it with mock content. Her explanation for why this works was that "Adoption happens when people see a tool solving a real problem from someone they trust."